You may have nothing to run when you reach the IAM roles step of setting up an Amazon S3 bucket as customer-owned storage for Enterprise Frontier Safeguards, which is in beta. All of the roles that Anthropic uses to access the bucket already exist if the bucket and its KMS key were created from the Claude Console's setup file. This holds for two of the setup options: deploying the **CloudFormation** stack and applying the **Terraform** file.